**Keeping words and context intact when splitting by length**

Splitting a document into equal-length strings (size-based chunking) can cut words apart and strip away the surrounding context. For a RAG (Retrieval Augmented Generation) application on the Claude API, the remedy is to let every piece repeat some characters from the pieces next to it. Words and sentences then have a better chance of appearing complete, and each piece carries more context. These repeated characters are called the overlap between chunks.